**Q: I want my agent to deliver results to Slack. My understanding is that launch-your-agent fakes that at first and connects it later. Is that so, and can I skip ahead?**

Your understanding matches the default. Slack and email both take real setup: an app, OAuth or a webhook, plus a vault. So Anthropic's launch-your-agent skill for Claude Code defaults to mocking the connector in v0, the first version, and wiring it for real in v1.

When you ask for delivery, the skill names the connector route and states the guardrail, which is drafts-only output plus an `always_ask` gate. Skipping ahead is allowed. If you want the connector on your Claude Managed Agents agent wired now, the skill does it after pulling the latest connector docs.